Leila maintains a script that fires when Claude Code finishes responding. If the project's tests are still failing, she wants the script to tell Claude so and have it carry on. She does not want that message to appear as though her script had broken.

The script is a Stop hook, and its counterpart for subagents is the SubagentStop hook. Claude Code 2.1.163 (June 4, 2026) let both kinds return `hookSpecificOutput.additionalContext`. What a hook returns there gives Claude feedback and keeps the turn going, and it is not labeled a hook error.

Leila changes her Stop hook to put a note such as "two tests in the billing module still fail" in `hookSpecificOutput.additionalContext`. She can do the same in a SubagentStop hook when a subagent is the one that stopped early.